**Q: Is there any case where answering "no PHI here" in the Verification Portal is the wrong move for an existing organization?**

Yes. It's wrong when your company holds both a Business Associate Agreement (BAA) with Anthropic and a Legacy Zero Data Retention (ZDR) arrangement. For Enterprise Frontier Safeguards (EFS), a beta feature, on Claude Models on Google Cloud (Anthropic managed), such a company should use EFS in a new organization.

Leave the current organization unconfirmed. Don't state in the Verification Portal that it's free of protected health information (PHI), and don't give that confirmation through your Anthropic account team either. Both routes are covered by the same rule. The instruction applies to the combination of a BAA and Legacy ZDR, and a BAA on its own doesn't keep you from using EFS on this platform.